# Planning memo: can our deployment turn Claude's thinking off?

**Question from the infrastructure group.** We reach Claude through more than one cloud. Does turning off thinking, which gives an answer with no up-front thinking, depend on where we call the model?

**Platforms.** The feature is stable everywhere on this list: the Claude API, Amazon Bedrock, Amazon Bedrock (bedrock-runtime), Claude Platform on AWS, Claude Models on Google Cloud in both the Anthropic managed and the Google managed form, and Microsoft Foundry. It is eligible for zero data retention (ZDR), with restrictions that apply to Covered Models.

**Models.** The choice of model decides more than the platform does. The supported models, by family:

- Opus: `claude-opus-5`, `claude-opus-4-8`, `claude-opus-4-7`, `claude-opus-4-6`, `claude-opus-4-5-20251101`
- Sonnet: `claude-sonnet-5-5`, `claude-sonnet-5`, `claude-sonnet-4-6`
- Haiku: `claude-haiku-5-5`, `claude-haiku-4-5-20251001`

**Values and limits.** These rules read the same on each platform above:

| Model | `thinking` value | Effort |
|---|---|---|
| Claude Sonnet 5.5 | `{"type": "between_tools"}` | `high` or lower |
| Claude Haiku 5.5 | `{"type": "disabled"}` | `high` or lower |
| Claude Opus 5 | `{"type": "disabled"}` | `high` or lower |

**Upgrade risk.** Claude Sonnet 5.6 has thinking on at all times. A request that carries `"between_tools"` over from Claude Sonnet 5.5 is rejected as "not supported for this model", and the message continues by pointing to `"thinking.type.adaptive"` with `"output_config.effort"` set to `"low"`. Constant thinking can add cost and latency, so a workload that moves to Claude Sonnet 5.6 should begin at `low` effort.